Copying a Service manifest from a teammate, Aisha notices a line about publishing addresses that aren't ready. She can't tell whether it belongs in her own setup.

The answer depends on how many replicas of the self-hosted Agent Proxy (public beta) she runs in Kubernetes for her Claude Code runners. When the proxy's pod uses `/readyz` as its readiness probe, the Service's `publishNotReadyAddresses` field follows this rule:

- **One replica**: set the field to `true`.
- **Several replicas**: omit the field.

Aisha is starting with one replica, so she keeps the line, as in Anthropic's example Service:

```yaml
spec:
  type: ClusterIP
  publishNotReadyAddresses: true
  selector:
    app: agent-proxy
  ports:
    - port: 8443
```

If her team later scales the proxy to several replicas with the same `/readyz` probe, she removes `publishNotReadyAddresses` from the Service.